# Permission settings in Claude Code

Three questions are answered by the permission settings in Claude Code's settings files: what Claude may do without asking first, which permission mode a new session starts in by default, and what the classifier behind auto mode allows. Two keys in this group matter most to administrators, and they work on different layers.

**Which rules count.** Permission rules come in three kinds (allow, ask and deny) and can be written in user, project, local or managed settings, in a file passed with `--settings`, or, for allowed tools, with the `--allowedTools` flag. By default Claude Code applies the rules from user, project, local and `--settings` files on top of the managed ones. The Boolean `allowManagedPermissionRulesOnly` limits which rules from those files and from `--allowedTools` apply. Its scope is Managed only, meaning the settings an organization deploys:

```json
{
  "allowManagedPermissionRulesOnly": true
}
```

Leaving it unset or writing `false` keeps the default behavior. Because the limit reaches ask and deny rules as well as allow rules, any rule the organization depends on belongs in managed settings.

**What the classifier decides.** In auto mode, a classifier blocks or allows actions. The `autoMode` key, set in user or managed settings, supplies your own rules for it. Its typical use is to name the repos, buckets and domains your organization trusts so that routine internal operations stop being blocked.

One nested key links the two layers. With `autoMode.classifyAllShell` set to `true`, the Bash and PowerShell entries in `permissions.allow` are switched off while the classifier reviews commands, so matching one of them no longer lets a command bypass review. That key needs Claude Code v2.1.193 or later, and it works differently in a Code Mode session.